**Is the first `terraform apply` on an existing Claude Tag channel or workspace reversible?**

*Q: If my first apply against our existing Claude Tag setup goes badly, I can roll it back, can't I?*

Cleared settings can't be brought back. With Anthropic's Terraform provider, the first apply on a Slack channel that's already set up in Claude Tag clears every stored setting that the resource's `settings` omits, apart from the channel's reply mode. A workspace resource's first apply likewise clears stored settings left out of `settings`.

The effect can be visible in Slack, since clearing settings can switch Claude on or off. To avoid the loss, import the channel or workspace, or write each setting you want to keep before applying. Claude Tag's API is a beta for Claude Enterprise organizations.